A data analyst looking at a map of her company's pipeline wants to show that a report pulls from a certain table, and she has forgotten what one of the labels stands for. Her map is a playground, a self-contained interactive HTML file, built from the concept-map template of the playground skill in the Playground plugin of Anthropic's repository anthropics/claude-plugins-official. The template defines both interactions. An edge, the link between two concept nodes, is drawn by clicking node A and then clicking node B; an arrow appears between them with the selected relationship type. She picks a type such as "reads from", clicks the report and then clicks the table. For the forgotten label she hovers over it: a tooltip, which is a div positioned absolutely over the canvas, shows description text.